**`ContextualVectorDB`**

`ContextualVectorDB` is a Python class in the Claude Cookbook guide "Enhancing RAG with Contextual Retrieval", published September 13, 2024. It extends the guide's basic `VectorDB` with automatic contextualization during ingestion. Contextualization means having Claude write a short description that situates a chunk (a piece of a split document) within its full document before the chunk is embedded. The class takes a step first demonstrated on one chunk and applies it across an entire dataset while the vector database is being built.